An operations engineer at a food-delivery company is laying out a status dashboard for the agent that rewrites restaurant menus. Before drawing any panels, she needs the exact field names that the backlog report will give her.

The agent runs in a Claude Managed Agents (beta) self-hosted environment, in which the company's workers poll Anthropic's work queue. A request to `GET /v1/environments/{id}/work/stats` returns an object of this shape:

```
{type:"work_queue_stats", depth, pending, oldest_queued_at, workers_polling}
```

The `type` field holds the value `"work_queue_stats"`, and the four other fields are `depth`, `pending`, `oldest_queued_at` and `workers_polling`. Those are the keys for her dashboard to read. The SDK method `client.beta.environments.work.stats(environment_id)` and the CLI command `ant beta:environments:work stats` report the same stats. She authenticates with `x-api-key`, sends the `managed-agents-2026-04-01` beta header, and calls from outside the worker host.